In some Claude applications that work with GitHub data, the developer's server leaves the GitHub API calls to another component. It communicates with Claude and with a second server, and that second server holds tools such as `get_repos()`, talks to GitHub's API directly and deals with the details peculiar to GitHub. The second server is an MCP Server for GitHub, and the arrangement follows the Model Context Protocol (MCP).